**Verification on every PR as team infrastructure**

Running a Claude Code verification loop on every pull request (PR) is, in Delba de Oliveira's words, "where verification stops being personal infrastructure and becomes team infrastructure." Her July 22, 2026 article illustrates the shift with a small number: a check written down to save one person two minutes a week now saves everyone two minutes a week, on every change.